After a week of troubleshooting, the serverless function behind a gym's class-booking assistant still writes far more log lines about its Claude calls than anyone reads. The developer wants to hear only about real failures.

The Anthropic TypeScript SDK has five log levels, listed here from most to least verbose:

| Level | What it shows |
|---|---|
| `'debug'` | Debug messages, info, warnings and errors |
| `'info'` | Info messages, warnings and errors |
| `'warn'` | Warnings and errors (the default) |
| `'error'` | Only errors |
| `'off'` | No log messages |

For failures alone, `'error'` is the match:

```typescript
const client = new Anthropic({ logLevel: "error" });
```

Leaving both the `logLevel` option and the `ANTHROPIC_LOG` environment variable unset gives `'warn'`. Deprecation warnings are an exception to the table, since they can appear at any level, including `'off'`.